**Q: Our standard bucket location in Europe isn't `europe-west4`. For EFS with the EU multi-region endpoint, can we start with ours and move later?**

No on both counts. Enterprise Frontier Safeguards (EFS, beta) on Claude models on Google Cloud (Google managed) defines three regions, each a group of endpoints, and every region you use needs a bucket of its own in a set location:

| Region | Endpoints | Bucket location |
| --- | --- | --- |
| `us` | US multi-region | `us-west3` |
| `eu` | EU multi-region | `europe-west4` |
| `global` | Global | `us-east4` |

Your `eu` bucket therefore goes in `europe-west4`. Moving it later isn't possible, because a bucket's location and name are both fixed after creation. The name also has to be globally unique.